Submitting a 700k-token uncached prompt to Claude Opus 5.5 through the Batch API costs $1.40 in input, at the ordinary batch rate of $2 per million tokens. A cache read deep in such a prompt likewise uses the usual cache hit multiplier for the model, a figure that varies between models. This follows from Claude's long context pricing: on Claude 4.6 and later models (Claude Haiku 5.5 excepted) and Claude Mythos Preview, batch and prompt caching discounts keep their standard rates across the full 1M token context window.